A photo editor's plugin builder lets hobbyists describe a filter while Claude edits the plugin's Python script and its JSON manifest. Most plugins have no tests, and broken scripts surface only when the editor tries to load them.

The builder uses Claude Platform's text editor tool (`str_replace_based_edit_tool`, type `text_editor_20250728` for Claude 4 and later models) with `claude-opus-5-6`. Changes should be verified after each edit, and this Python helper checks syntax:

```python
import ast

def verify_changes(file_path):
    """Run tests or checks after making changes."""
    try:
        # For Python files, check for syntax errors
        if file_path.endswith(".py"):
            with open(file_path, "rb") as f:
                ast.parse(f.read(), file_path)
            return "Syntax check passed"
        return "No checks defined for this file type"
    except (OSError, SyntaxError, ValueError) as e:
        return f"Verification failed: {e}"
```

It opens `.py` files in `"rb"` mode and parses them. An `OSError`, `SyntaxError` or `ValueError` becomes a "Verification failed" message. The manifest is not checked: it gets "No checks defined for this file type".